Free-text close-out notes are the prose a technician writes on finishing a maintenance work order, and the breakdown-diagnosis skill's reference calls them the highest-value input in the Claude for Manufacturing plugin. Its example reads: "Bearing was hot, replaced, coupling was misaligned again." That one sentence holds a diagnosis, a repair, and a recurring root cause that nobody has acted on. The reference argues that such notes come from the person with hands on the machine, that they are the plant's most honest record, and that "nobody has ever aggregated it."